**The `--settings` flag in Claude Code**

`--settings` passes settings to Claude Code on the command line, including as inline JSON:

```bash
claude --settings '{"spinnerTipsEnabled": true}'
```

This level sits above every settings file except managed settings, so the session shows spinner tips even when your own files say `false`. The flag lasts for a single session and writes nothing to any file. On the next start, the values from your files apply again.